Is it necessary to tell Claude to tidy its saved files? By default it is not, since that guidance already reaches Claude without any work from the developer. If stale or redundant files pile up anyway, a prompt can press the point by asking Claude to keep the folder up-to-date, coherent and organized, to rename or delete files that have lost relevance, and to avoid new files unless they are necessary. The built-in guidance comes from the tool description of the Claude API memory tool, which holds Claude's cross-conversation files in `/memories`.